**Briefing: Office Agent, Claude Science, Claude Code and daily summaries in Claude organization analytics**

Claude's organization Analytics API has distinct object types for different products. This briefing covers several of them.

*Office Agent.* Two objects describe Office Agent activity for a single user on a given day. `AnalyticsOfficeMetrics` is the wider view, with the user's metrics broken out by Office product. `AnalyticsOfficeProductMetrics` is the narrower one and holds the metrics within one Office product.

*Claude Science.* Activity metrics for a single user on a given day in Claude Science are held in `AnalyticsScienceMetrics`.

*Claude Code output.* The `AnalyticsLinesOfCode` object reports lines of code added and removed via Claude Code. It has two fields, both numbers. `added_count` is the lines of code added, and `removed_count` is the lines of code removed. Additions and removals are reported separately, so a net figure is the first minus the second.

*Daily summaries.* The endpoint below returns organization-wide activity summaries for a date range:

```
GET /v1/organizations/analytics/summaries
```

Each per-day entry in the `/summaries` response is an `AnalyticsSingleDayActivitySummary` object.

The units of measurement differ across these types. The Office Agent and Claude Science objects describe one user on one day. The summary object describes one day within an organization-wide response. `AnalyticsLinesOfCode` describes code changes made through Claude Code as a pair of counts.